# Decision guide: two ways for an AKS pod to federate with the Claude API

Workload Identity Federation (WIF) exchanges a workload's identity token for a short-lived Anthropic access token. A pod on Azure Kubernetes Service (AKS) starts with a Kubernetes-projected service account token, signed by the cluster's OpenID Connect (OIDC) issuer. It has two ways to use that token.

| | Entra Workload Identity | Direct Kubernetes token |
|---|---|---|
| Token presented to Anthropic | Access token issued by Microsoft Entra | Projected service account token |
| Issuer registered with Anthropic | Your Entra tenant | The AKS cluster's OIDC issuer |
| Entra exchange | Required | Skipped |

**The Entra-mediated route.** The service account is federated with a user-assigned managed identity. At runtime the pod takes the file named by `AZURE_FEDERATED_TOKEN_FILE`, trades it at `https://login.microsoftonline.com/<TENANT_ID>/oauth2/v2.0/token` through a federated `client_credentials` grant, and hands the resulting Entra token to the Anthropic SDK. The federation rule, which lists the claims Anthropic requires, is checked against this Entra token and can match the managed identity's object ID in `oid`. The registered `issuer_url` must be exactly the token's `iss`, which for v2.0 tokens reads `https://login.microsoftonline.com/<TENANT_ID>/v2.0`. Choose this route when Anthropic should see the pod as a managed identity in your tenant, with the same claim shape as managed identity workloads on VMs or App Service.

**The direct route.** The pod leaves Entra out and presents the projected token to Anthropic itself. Choose it when you want to register the cluster's OIDC issuer with Anthropic in place of the tenant.

If you need the cluster's issuer URL, read it with:

```bash
az aks show --resource-group <RESOURCE_GROUP> --name <CLUSTER_NAME> \
  --query oidcIssuerProfile.issuerUrl -o tsv
```

On the Entra route, that URL is the `--issuer` of the managed identity's federated credential.